# Questions and answers: bounding boxes for text fields on non-fillable PDF forms

**Where are these rules written?**
They are in `research-agent/.claude/skills/pdf/FORMS.md` in the GitHub repository anthropics/claude-agent-sdk-demos. That file, part of the research-agent demo's pdf skill, is Claude's procedure for filling out PDF forms, and it requires the steps to be done in order with no skipping ahead to writing code.

**How many bounding boxes does a text field need?**
In the visual analysis step for forms without fillable fields, Claude determines two rectangles: one around the field's label and one around the area where text is entered.

**May the two overlap?**
They must not intersect. The entry box takes in only the data area, typically found immediately to the side of the label, above it or below it.

**How large should the entry box be?**
It must be tall enough and wide enough to contain the text placed in it.

**"Name:" is printed inside a box. Where does the text go?**
The input area begins to the right of the label and continues to the edge of the box.

**What if "Email:" is followed by a line?**
The input area lies above the line and includes its whole width.

**And if the label is printed beneath the line?**
The area is again above the line and spans all of it. FORMS.md notes that signature and date fields often use this layout.

**What about a prompt such as "Please enter any special requests:" with a line below it?**
There the area extends from the bottom of the label to the line and covers the line's entire width.